An engineer maintains a recipe-tagging service on Kubernetes that calls the Claude API. She wants to drop the long-lived secret mounted into each pod, but wonders what the pod could present as proof of who it is.

Workload Identity Federation (WIF) begins with a JWT, a signed token that the workload's own identity provider issues. Most platforms already make one available. Her pods can use a Kubernetes projected service-account token. Elsewhere the JWT comes from the Google Cloud metadata server, the Azure Instance Metadata Service (IMDS), or the GitHub Actions OIDC endpoint.

Two parts of that token tell Anthropic who is calling. The `iss` claim names the provider that issued it, while `sub` and the other claims pick out the particular workload. The Anthropic SDK then trades this JWT for a short-lived Anthropic access token.